Once a streamed product description finishes, Amara's e-commerce script has to save it. She has been appending every fragment to a list and joining them at the end.

The `MessageStream` that `client.messages.stream()` yields in the Anthropic Python SDK already accumulates the reply. Three methods block until the stream has been read to completion, and they differ in what they give back:

- `until_done()` only waits for the end of the stream.
- `get_final_message()` returns the accumulated `Message` object.
- `get_final_text()` returns all `text` content blocks concatenated together.

```python
async with client.messages.stream(
    max_tokens=1024,
    messages=[{"role": "user", "content": "Describe a ceramic mug."}],
    model="claude-sonnet-5-6",
) as stream:
    description = await stream.get_final_text()
```

Amara needs only the words, so `get_final_text()` replaces her list. The synchronous client has the same methods without `await`.